**How a Workload Identity Federation exchange works on Claude Platform**

Workload Identity Federation (WIF) lets a workload call the Claude API using an identity it already holds. The workload takes the OIDC JWT that its identity provider issued and trades it for a short-lived Anthropic token. The trade is a call to `POST /v1/oauth/token` with a JSON body that follows the RFC 7523 `jwt-bearer` grant. Applications built on the Anthropic SDK can leave this request to the SDK, which assembles it from environment variables.

Four fields are mandatory:

```json
{
  "grant_type": "urn:ietf:params:oauth:grant-type:jwt-bearer",
  "assertion": "eyJhbGciOiJSUzI1NiIs...",
  "federation_rule_id": "fdrl_...",
  "organization_id": "<organization UUID>"
}
```

The `grant_type` value never changes. The `assertion` carries the provider's JWT, `federation_rule_id` names the federation rule that the server evaluates, and `organization_id` is the UUID of the Anthropic organization.

A fifth field, `service_account_id`, is optional. It does not choose the identity of the minted token, because the federation rule decides which service account the token acts as. A caller that includes the field must supply the `svac_...` ID of that rule's target account.

The reply is a standard OAuth 2.0 token response with four fields. The `access_token` string is the Anthropic token and begins with `sk-ant-oat01-`. The `token_type` is always `Bearer`. The integer `expires_in` counts the seconds left before expiry, and `scope` reports the OAuth scope that the matched rule granted. Later API requests present the token in the header `Authorization: Bearer <token>`.